**Passing `thinking` blocks back to Claude Fable 5.2**

`thinking` blocks carry Claude Fable 5.2's reasoning in a Messages API conversation. Send them back unchanged on every turn, and include the empty ones. Claude Fable 5 can't read blocks that Claude Fable 5.2 produced. When a router or fallback moves a conversation from `claude-fable-5-2` to `claude-fable-5`, the API drops those blocks, the request succeeds, and Claude Fable 5 runs without that reasoning.